`web_fetch` in Claude Managed Agents accepts domain lists whose entries cannot include a path. The rule holds for both `allowed_domains`, the only hosts the tool can reach, and `blocked_domains`, the hosts it can never reach. An entry such as `example.com` has no path, while `example.com/docs` does and breaks the rule. This restriction is a difference between Managed Agents, where web domain restrictions are in beta, and the Messages API.